Who keeps the list of open tabs? A developer building a grant-research assistant for nonprofits on `claude-sonnet-5` assumed Anthropic tracked it, then noticed that the browser runs entirely on his own server.

With the browser use tool (`browser_toolset_20260801`), the application is the source of truth for which tabs exist. Claude refers to a tab by its `tab_id`, and the application reports tab state in a `browser_state` content block inside the tool result:

```json
{
  "type": "browser_state",
  "tabs": [
    { "tab_id": "tab-1", "title": "Open grants", "url": "https://example.com/grants", "active": true }
  ]
}
```

That JSON never reaches Claude as written. The API renders `tabs` into the text that Claude reads, and does the same for any download entries in the block's `state_changes` field. The developer supplies accurate structured data, and the API produces the wording.